Claude Models on Google Cloud (Anthropic managed) and Claude Platform on AWS handle workspace roles and API keys differently from other Claude Platform setups. Workspaces divide an organization's API usage among teams, projects or environments. Team-isolation designs, such as giving engineering developer access and giving data science its own API keys, rely on roles and keys. An organization on either of these two cloud platforms should review how access works there before planning its workspaces.